**Looking up Service names before editing the sandbox values file**

Switching self-hosted Claude Managed Agents sandboxes on Kubernetes to the egress gateway begins with a lookup:

```bash
kubectl -n cma-server get svc
```

The command lists the server's two Services, which a fresh install calls `cma-server` and `cma-server-egress`. Those names go into `cma-values.yaml` as `serverService` and `serverEgressService`, alongside the gateway's chosen address as `serviceIP`. All three belong in a new `gateway` block under `egress`. Keep the existing `egress` values, and change only `egress.mode`, which becomes `gateway`.